A platform engineer at a publishing house wants to pick which GitHub permissions editors grant when they sign in from Claude, rather than accept whatever the app asks for.

In Claude Desktop on 3P (third-party), the `scope` field of the GitHub entry in `managedMcpServers` does this. It is a string of GitHub OAuth scopes separated by spaces, and it needs a `clientId`, the client ID of a GitHub OAuth app with device flow enabled. When `scope` is unset, Desktop's default scopes apply.

```json
{
  "name": "github",
  "server": "github",
  "clientId": "<oauth-app-client-id>",
  "scope": "<first-scope> <second-scope>"
}
```

If the engineer uses a GitHub App instead, `scope` is ignored, because a GitHub App's registration sets its scopes.